# How to handle the advisor and speed settings when moving a Claude Managed Agents agent to Claude Fable 5.2

Changing the model of a Claude Managed Agents agent can involve more than one field. These steps cover the advisor and speed settings that need attention alongside the model name.

1. **Set the agent's model.** The ID for Claude Fable 5.2 is `claude-fable-5-2`.

2. **Update the advisor, if the agent has one.** The agent's own model is the executor, and the advisor has a separate `model` value. An executor on Claude Fable 5.2 needs an advisor on Claude Fable 5.2 or Claude Mythos 5.2, so change that value to `claude-fable-5-2` or `claude-mythos-5-2` at the same time as step 1.

3. **Pick an advisor you have access to.** Claude Mythos 5.2 matches Claude Fable 5.2 in capabilities, but only organizations verified through an Anthropic verification program, such as the Cyber Verification Program, can use it. Request access by applying to the program for your use case or by contacting your Anthropic account team. Without verification, use `claude-fable-5-2` as the advisor.

4. **Remove the fast speed setting.** If the agent's `model` object sets `speed: "fast"`, delete it. Both 5.2 models do support fast mode in Messages API requests, but the setting should come out of the agent's configuration. Priority Tier isn't supported for either model.

5. **Revise cost estimates.** Both models are priced at $8 USD per million input tokens, $40 USD per million output tokens, and $0.20 USD per million prompt cache read tokens. The matching figures for Claude Fable 5.1 and Claude Mythos 5.1 are $10, $50, and $0.25 USD.